A chief of staff at a consulting firm must tell leadership whether letting Claude pick models has caught on, what it costs, and whether consultants like it.

The "Auto model" page in Analytics answers these questions for Auto, the model router in unified Claude (beta, Enterprise plan). It shows:

- **Adoption:** the share of members who use Auto and the share of their chats that run on it, week by week.
- **Model mix:** the share of chats on Opus, Sonnet, Haiku, and other models, compared with the 30 days before Auto, plus which models Auto picked and which members picked themselves.
- **Cost:** how usage and spend per member have changed since Auto was turned on.
- **Member feedback:** summarized results of an optional survey that admins can send to end users.

Usage and cost data can take a couple of days to appear, and some organizations don't have this page.